BrowseComp and Terminal-Bench 2.0 both showed improved scores for Sonnet 4.6 when it had Opus 4.6 as an advisor, a model it could consult for guidance, according to evaluations that Anthropic reported on April 9, 2026 with the launch of its advisor tool. The advised configuration also cost less per task than Sonnet 4.6 alone. Thinking was turned off in all of these runs, and the Sonnet 4.6 runs used medium effort.